**I grabbed the domain verification record for our Linked billing app weeks ago, and IT only just added it. Now the Claude Console says it expired. I thought these didn't time out?**

They do. The DNS TXT record that proves a domain for a Linked billing app (Claude Platform OAuth, beta) is good for 30 days. That period is counted from the moment the Console first shows you the record, and the date it was added to DNS doesn't matter.

When **Check** reports that the record has expired, click **Get a new record** and add that new record where your domain's DNS is managed. Then click **Check** again, allowing for the DNS change to take effect.